**Q: Distribution Design principles for marketplace slash commands, per plugin-dev's command-development skill. Which ones?**

There are five: Universal, Self-contained, Graceful, Forgiving and Helpful. They appear in the best practices summary of `marketplace-considerations.md`, a reference file of the command-development skill in the plugin-dev plugin (repository anthropics/claude-plugins-official). They apply to Claude Code slash commands distributed through marketplaces, which, according to that guidance, need more consideration than commands written for personal use, because they must work across environments and serve users the author doesn't know. Distribution Design is one of three groups in the summary; the other two are Marketplace Success and Quality Standards.